**Decision guide: from a Zoom Phone symptom to its likely cause**

The Zoom Phone 5-Minute Preflight Runbook closes with a fast decision tree, its seventh step. The six steps before it confirm product prerequisites, app and OAuth, integration surface, event/data correlation, migration posture and security controls. The whole checklist sits in the phone skill of the partner-built Zoom plugin in Anthropic's knowledge-work-plugins GitHub repository and is meant for use ahead of deep debugging. The tree matches four symptoms to their causes.

**Is the Smart Embed iframe visible while no events come through?** The runbook names two suspects. The init sequence may be missing, or the origin filtering may be bad.

**Does OAuth succeed while API calls return 401 or 403?** Look for a scope mismatch or a stale authorization. Working OAuth does not rule out either cause, since the runbook lists both for exactly this combination.

**Did the data pipeline break after an endpoint or event upgrade?** The runbook gives a single cause for this symptom, which is missing v2/v3 field mapping.

**Does clicking a URI produce no result?** Two explanations apply. The platform or client state may be unsupported, or the URI scheme may be wrong.

Three of the four branches offer a pair of possible causes, so both need to be checked. Only the broken-pipeline branch points to one cause.